**Which status code tells me that a local session has fully expired, versus me sending a bad ID, on the Compliance API messages endpoint?**

A malformed session ID returns 400 Bad Request. A session whose calls have all aged past retention returns 404 Not Found, but that status is shared. You also get 404 for sessions that don't exist, sessions in organizations your key cannot read, and sessions with zero data retention in effect, so the status code alone won't identify expiry.

Partial expiry isn't an error. If only the earliest calls have aged out, the transcript opens with a single placeholder whose `provenance.type` is `content_unavailable` and whose `reason` is `retention_elapsed`, and the retained messages follow it.